**Append the definition instead of rewriting the list**

Halfway through a Claude Fable 5.1 session, an agent needs a tool definition it did not start with. Writing it into the tool list as a plain tool would invalidate the reasoning produced so far, because the Claude API compares full tool definitions when it verifies replayed `thinking` blocks. Appending avoids that: the new definition is added after what already exists, and the list stays as it was. The appended item is a `tool_addition`, available under the beta `inline-tools-2026-09-15`.